Kenji is a platform engineer at an insurer where all AI requests already travel through Amazon Bedrock. The actuaries are asking for Claude inside their spreadsheets, and Kenji expects that this means creating and managing a separate Claude login for each of them.

Those logins are not required. When an organization routes its AI traffic through Amazon Bedrock, Google Cloud Vertex AI, Microsoft Foundry, or an LLM gateway, its admin can deploy the Claude for Excel add-in without individual Claude accounts. This differs from the self-install route, where each person signs in with a Claude account. Since the insurer uses Amazon Bedrock, Kenji can ask the admin to deploy the add-in through the third-party platform route, following the guide titled "Use Claude for M365 with third-party platforms".